**Q: Runlayer's Runtime Security is basically just a prompt injection filter, yes?**

It covers more than that, by Runlayer's description. Runlayer says Runtime Security protects a business from rogue agent actions, and prompt injection is only the first example it names. The others it lists are exposure of credentials and personally identifiable information (PII), data exfiltration, and intent drift. The listing introduces these with the word "like," so they are given as examples of rogue agent actions rather than a complete inventory. These protections are Runlayer's own claim in its Claude Marketplace listing, where it appears as an AI security and enablement platform powered by Claude.